# Decision guide: choosing a path through sentry-autofix setup

sentry-autofix is a Claude Managed Agents quickstart that opens pull requests for Sentry errors. Setting it up involves three choices.

**Guided or by hand?** Both routes need Node 22.9 or later, `jq`, the `ant` CLI at 1.34 or later, and Anthropic auth through `ant auth login` or an API key from platform.claude.com.

Take the guided route if you have Claude Code and want help choosing a Sentry project. Running `./start.sh` from `managed-agents/sentry-autofix` installs or updates Sentry's Agent Plugin for Claude Code at project scope, noted in `.claude/settings.json`, and opens Claude on the `CLAUDE.md` walkthrough. The plugin's authenticated MCP connection lets Claude list organizations and projects, and later find the demo issue's short ID. Expect two Sentry authorizations. If the plugin's `sentry` server shows as unauthenticated, sign in with `/mcp`; Claude Code keeps that OAuth session to itself, so the vault used by webhook-started sessions gets a separate credential.

Go by hand if you prefer to run the commands yourself:

```bash
ant auth login
npm install
./agents/setup.sh
```

Here `ant apply` creates the agent, environment and vault before `npm run sentry-login` stores the OAuth credential. Afterwards, fill in `GITHUB_REPO_URL`, `GITHUB_TOKEN` and `SENTRY_CLIENT_SECRET` in `.env`.

**One issue or all new ones?** `npm run fix -- SHOP-1A` handles a single issue by its short ID and needs no webhook. `npm run dev` waits for new issues at `http://localhost:3000/webhooks/sentry`.

**Which code to try it on?** For a trial, use `demo-app/`, the small Express checkout service bundled with the quickstart, which has a real bug to fix.